**Getting the proof file contents from a Google KMS key**

With a signing key in Google KMS, the text for the official MCP Registry's HTTP verification file comes from an initial login attempt. Look for the "Expected proof record" in the output, which reads `v=MCPv1; k=ed25519; p=${PUBLIC_KEY}`, and save it as `./mcp-registry-auth`. Serve the file from your domain at `/.well-known/mcp-registry-auth`, then repeat the attempt to finish logging in to the Registry, which is in preview. Both runs use `mcp-publisher login http google-kms`.

```bash
mcp-publisher login http google-kms --domain="${MY_DOMAIN}" --resource="projects/${MY_PROJECT}/locations/global/keyRings/${MY_KEYRING}/cryptoKeys/${MY_KEY_NAME}/cryptoKeyVersions/1"
```